An AI security server can be failing while claude.ai shows nothing wrong with it. This affects Claude Enterprise organizations that use Inference hooks, which send chosen traffic to their own server for verdicts. When the failure counters are unreadable on Anthropic's side, the display falls back to zero failures and an empty error list, with no message that the read went wrong. The display in question is the endpoint health panel on the Inference hooks settings page, and it is best-effort.